**Q: We host our own environment for Claude Code cloud sessions. Is there any way for a managed settings file to take effect there?**

There is. A self-hosted environment for Claude Code cloud sessions also reads the managed settings file inside its runner image. Managed settings are the organization-level settings used for security policy and compliance requirements, and the file form is `managed-settings.json`. The location matters: a copy on a developer's own device doesn't reach a cloud session, while the one in the runner image is read. Having the file in the image doesn't guarantee that its values are the ones in force. Claude Code's rules for combining managed sources decide when that file applies, so check them if your organization also uses server-managed settings.